No final draft of an outgoing cease-and-desist letter should reach disk until a pre-delivery checkpoint, the "loud gate", has run, and Claude is told never to skip it. The gate is the last of seven steps: identify-the-right, identify-the-conduct, identify-the-relationship, identify-the-demand, calibrate-to-posture, draft, and the gate itself. Together these steps make up send mode, selected with the `--send` flag, of the `cease-desist` skill in Anthropic's `ip-legal` plugin in the `anthropics/claude-for-legal` repository.